**Q: A colleague told me to click Finish setup, but my EFS page has a Set up organizations button under "You're approved." Same thing?**

No, it's a different outcome. On the Enterprise Frontier Safeguards (EFS, in beta) application page in Anthropic's Verification Portal, **You're approved** paired with **Set up organizations** tells you that the EFS terms aren't open to your company. To pursue EFS, click **Contact support**.

The data retention exemption remains within reach where Legacy zero data retention (Legacy ZDR) applies. Under it, Covered Models, the models that require data retention, run under your vendor's Legacy ZDR. It involves no terms: tell the vendor that you're approved, and it takes effect once the vendor moves your requests.